**Pre-flight check for an agent that delegates work**

Start with the main agent's model, then go through every predefined agent listed for subagents or workflows and confirm that each has a supported model too. After that, make sure an agent environment exists and the SDK or CLI is at its latest version. The list extends past the main agent, and so does the feature being prepared for: async tools in Claude Managed Agents (beta), where agents continue while tool calls run. Its `async_tools` setting governs workflow run threads and subagents along with the primary thread.